Holes in a session transcript, with no error anywhere in the logs, are the mark of a dropped and re-opened stream in Claude Managed Agents. Events kept being emitted while the client was disconnected, and the fresh SSE (server-sent events) connection does not replay them; it starts at the present moment. To fill the hole, the client reads the complete history on reconnect, ahead of any live events, and uses event IDs to avoid handling the overlap twice. The call that supplies that history is `events.list()`.